The end-to-end tests of the Claude Agent SDK for Python, in the `e2e-tests/` directory of anthropics/claude-agent-sdk-python, cost money to run. They make actual API calls to Claude, and those calls incur costs based on the user's Anthropic pricing plan. According to the e2e-tests README, each test typically uses 1-3 API calls, the prompts are kept simple to minimize token usage, and the complete suite should cost less than $0.10 to run.